What an injured worker receives during recovery depends on one calculation: an average taken over 52 weeks of gross earnings. Workers' compensation insurance calls this number pre-injury average weekly earnings. Anthropic's customer story about DXC Technology, the company that operates core systems for insurance carriers, brokers and third-party administrators, presents a use case built on that number as the clearest example of how DXC advanced its AI work using Claude.